A staffing agency's administrator edits the candidate-screening plugin in claude.ai and saves, but recruiters see no difference. A build uploaded earlier never appeared either. The day before, an automated job had switched recruiters to a specific version.

Two side effects of that job explain it. When `POST /v1/organizations/plugins/{plugin_id}` in the Claude Enterprise Plugins API successfully changes the served version (the version members receive), it sets the plugin's pin through the API. After that, saves in claude.ai leave the served version alone until someone chooses a version in claude.ai or a publish into the plugin goes through. The plugin remains pinned in both cases.

The request also cancels any wait. A version that was waiting for its content scan stays stored and is served only if someone chooses it, for example by sending its ID as `served_version_id` to the same endpoint.